Someone studying the transports of the Model Context Protocol (MCP) will find both STDIO and StreamableHTTP taught on Claude Academy. STDIO has one lesson. StreamableHTTP has three: a lesson on the transport, an in-depth lesson, and a lesson on state. Ahead of these four sits a lesson about JSON message types. Together the five form the "Transports and communication" part of the course "Model Context Protocol: Advanced Topics".